**If the credit token is bad, does the retry just go through at full price?**

*I figured the Claude API would quietly ignore a `fallback_credit_token` that it can't redeem and answer anyway.*

Not by default. When the token fails, the retry comes back as a 400 error and you get no answer from the fallback model. The `fallback_credit_token` is the value that a refusal returns in `stop_details` under fallback credit, a Messages API beta (`fallback-credit-2026-07-01`) that cuts the cost of retrying on another model.

You have two ways to deal with this. One is to catch the 400 in your own retry code and recover from it there. The other is to send `{"token": token, "mode": "best_effort"}` where the plain string would go, which gets you the answer at the normal price when the token fails.